The `review-pr` command in the GitHub repository anthropics/claude-code-action ends with instructions on how Claude should deliver its pull request feedback. Specific issues go in inline comments, general observations or praise go in top-level comments, and the feedback is to be kept concise. The file `.claude/commands/review-pr.md` states these rules in three lines:

```
Provide feedback using inline comments for specific issues.
Use top-level comments for general observations or praise.
Keep feedback concise.
```